**`"available"`, `"auto_install"`, and `"required"` as per-plugin levels**

In a `"by_plugin"` marketplace entry for Claude Desktop on 3P (version 20.3155.0 or later), these three levels act on one plugin as they would on a whole marketplace. `"available"` leaves installation to the user. `"auto_install"` installs the plugin but respects an uninstall. `"required"` installs it and blocks uninstalling or disabling. The last two need the same pin as a whole marketplace does, where a pin is a full commit SHA in `ref` or a `manifestSha256`.

```json
"plugins": { "deploy-guard": "required", "expense-policy": "auto_install", "*": "available" }
```